Additive permissions describe how several custom roles combine on Claude Enterprise plans. A member who belongs to multiple groups with different custom roles gets the union of all permissions from all of those roles, so a feature granted by any role is granted to the member. One role therefore can't remove a permission that another role provides. Mobile app restrictions are the exception: if any of a member's custom roles restricts mobile apps, that restriction applies.